Two engineers at a publishing house disagree. One wants their manuscript-upload agent to drop old screen images; the other wants it to summarize its history every few turns. They ask which is right.

Anthropic's "Best practices for computer and browser use with Claude" (May 13, 2026) treats the two techniques as complementary. The cache-aware rolling buffer, which prunes old screenshots in batches, runs turn to turn to keep token growth manageable. Compaction, which replaces the conversation with a summary, is used occasionally to reclaim the rest of the context window without losing earlier context. The second engineer's schedule is the problem: each compaction event invalidates the prompt cache by design, so Anthropic says it should happen rarely, not every few turns.